**I'm reading through the k12-lesson-differentiation skill for the first time. When it builds a social studies lesson, where does the standard go, and can it be summarized to save room?**

The standard goes into two fields of `differentiation.json`, and it cannot be summarized there. The social studies mapping of the `k12-lesson-differentiation` skill, in the anthropics/k12-teacher-skills repository, assigns `shared.standard_code` and `shared.standard_text` to the C3 or state standard, copied verbatim. C3 refers to the C3 Framework, which the skill treats as an inquiry design framework. The mapping also fixes the subject field: `shared.subject` is set to the string `"Social Studies"`.